**I'd like to tidy up by renaming the default Workspace in our Claude Console organization, or just getting rid of it. It works like any other Workspace, right?**

It doesn't. The default Workspace, which is created along with a new Claude Console organization, has restrictions that other Workspaces lack. You cannot rename it, change its color, archive it or delete it, and you cannot set a spend limit on it either. To manage it, open the API keys page at platform.claude.com/settings/keys and pick "Default" in the Workspace dropdown menu. If you want a Workspace with a custom name or its own spend limit, an Organization Admin can create a new one.